**Q: We route model traffic through an LLM gateway. In the Enterprise Admin Console for Claude Desktop, do I always have to fill in the OIDC settings?**

No. It depends on who runs the sign-in. In both cases, set **Credential kind** on the **Connection** page to **Interactive sign-in**.

- **LLM gateway with your identity provider**: fill in **Gateway SSO IdP (OIDC)** with your issuer URL and client ID. Claude Desktop sends the user's token to your gateway on every request, and your gateway validates it.
- **Gateway that runs its own sign-in**, such as a Claude apps gateway: leave **Gateway SSO IdP (OIDC)** empty.

Either way, this authentication is separate from the user's Claude sign-in.